An attempt at an anonymous mobile login has its own entry type in the activity feed of the Claude Compliance API, which lists compliance activities for the authenticated tenant at `GET /v1/compliance/activities`. What the entry records is that the login was attempted. To list these events on their own, pass the type name `anonymous_mobile_login_attempted` in the `activity_types[]` query parameter.